**Q: My MCP tool has a description, but how do I explain the individual arguments to Claude? A name like `doc_id` doesn't say much.**

Use Pydantic's `Field` class. In the MCP Python SDK, you import it and set it as the value of each parameter in the tool function's signature, with a `description` that states what the argument should contain:

```python
from pydantic import Field

def read_document(
    doc_id: str = Field(description="Id of the document to read")
):
    ...
```

The `@mcp.tool` decorator above the function covers the tool as a whole, while each `Field` covers one argument. These descriptions help Claude understand what every parameter expects. They can carry rules as well as labels; a find-and-replace tool can describe its search argument as "The text to replace. Must match exactly, including whitespace."